`user.message`, `user.define_outcome` and `user.interrupt` are three of the user events in Claude Managed Agents (beta). The first, `user.message`, carries a user message whose content can be text, an image or a document. With `user.define_outcome`, you define an outcome that the agent works toward. `user.interrupt` stops the agent while it is running, with one limit: it ends no workflow run.